A gym chain is about to put a Claude membership assistant on its public website. In a trial, some visitors asked it for homework help and others tried to provoke rude replies. The developer wonders whether to rely on Claude alone or add protection of her own.

Claude is inherently resilient to misuse, out-of-scope queries and inappropriate responses. Preventing these risks still matters in deployment, especially in customer service, so additional input and output guardrails are recommended. Guardrails are safeguards on what enters the chatbot and what it sends back.

Her options include input validation and harmlessness screens against jailbreaks, fact-checking and citations against hallucination, and cross-checks against company policy. She can also filter competitor mentions, prevent unauthorized promises, keep the assistant's style consistent, and remove personally identifiable information from responses unless it is explicitly required and authorized.